An agile coach preparing a retrospective wants to see what slipped, where work piled up and who carried most of it. In the build plan for Canopy, the JIRA-like app specified in `prompts/canopy/BUILD_PLAN.md` of Anthropic's archived repository anthropics/riv2025-long-horizon-coding-agent-demo, the reports dashboard goes beyond burndown and velocity charts with three more reports.

The sprint report lists completed issues, issues not completed and carried over, issues added during the sprint and issues removed during it, along with a commitment accuracy percentage. The cumulative flow diagram is an area chart of status over time, stacked by status category, which shows bottlenecks visually. Pie charts break issues down by type, priority, assignee and label, and clicking a slice filters the board, so the assignee chart leads straight to one person's cards.